**My Claude Code plugin's `command` source calls a script by a relative path in my project folder, and it isn't found. Doesn't the command run from the project I opened?**

It doesn't. For a `command` plugin source, the marketplace entry type where a shell command supplies the plugin directory, Claude Code runs the command from the user's home directory. A path relative to your project therefore won't lead to the script. Give an absolute path, or use a command that is on `PATH`, such as `my-tool` here:

```json
{ "source": "command", "command": "my-tool claude-plugin-path" }
```

The shell matters as well. Claude Code runs the command through `sh`, or through `cmd.exe` on Windows, so write syntax that works in the shell your users' platform uses.